Fewer "can someone help me run this" requests to the bioinformatics core is one sign Anthropic expects once Claude Science has scaled. Others are skills shared across therapeutic areas and new hires who have the lab's encoded pipelines from their first day. The reasoning is that computational biology has much common structure, so an oncology single-cell skill already covers most of an immunology one. The Claude Science adoption roadmap describes this as skills compounding across groups.